Applying the same step to a very long list of items is handled better by a workflow run than by a roster of subagents. The same goes for reviewing documents by the hundred or checking many sources against each other. Claude Managed Agents (beta) covers such jobs with dynamic workflows, which the `multiagent_20261001` type enables by default. Leave them on for every team unless the user declined workflows or asked for low cost, state in the coordinator agent's `system` prompt when to start a run, and give the session a budget, whose amount is in cents ("500" is $5).